**Q: We work with an outside agency, and I'd like them to see something I built in Claude. Can an artifact go to somebody who isn't in my organization?**

It can, on one condition: your admin has to allow it. When Anthropic announced that Claude Docs, Claude Slides, and Claude Design were out of beta, it listed external sharing among the changes to artifacts, in these words: "you can share with people outside your organization if your admin allows it." Whether the agency can receive your artifact therefore depends on your admin's decision. Without that permission, sharing outside the organization isn't available to you.